**Can I quit my terminal after enabling Remote Control in Claude Code? What about sleep?**

Don't quit it. Remote Control lets you steer a locally running Claude Code session from your phone or a browser, and it depends on two things: your computer stays on, and the `claude` process keeps running. Closing the terminal or stopping that process takes the session offline, even if the computer itself is still powered on.

Sleep is handled differently. When the laptop sleeps or you close the lid, Claude Code reconnects automatically once the machine comes back online. If the computer must be closed or shut down before the task finishes, a cloud session, which runs in a cloud VM, is the better fit.